**Does Claude Tag read-only mode cover instructions and the model?**

*Just the on/off toggle, or other settings too?*

Other settings too. Claude Tag read-only mode, the organization setting that limits manual edits, makes both claude.ai and Slack reject a person who tries to switch Claude on or off, and it also rejects edits to other setting values. Instructions and the model are two examples of such values. Someone who wants to reword Claude's instructions or select a different model needs that change made by your pipeline, the scripts or Terraform configuration that call the Claude Tag API. The mode doesn't affect those API calls. The API is in beta and limited to Claude Enterprise organizations.